**Q: I want to see how a currency has moved over time, but with the surrounding picture too, not only the price. Which FXMacroData command in Claude does that?**

Use `/currency-context`. In the FXMacroData plugin for Claude, this slash command researches currency history and sets it alongside four other kinds of information: policy, curves, positioning and commodity context. The Claude marketplace listing describes it as "Research currency history alongside policy, curves, positioning and commodity context". It differs from the plugin's `/pair-brief` command, which gives a macro view of a foreign exchange (FX) pair through its rate differential, inflation gap, spot and upcoming event risk.